**Q: Zoom Video SDK Linux error 4002. Meaning? And which codes cover video?**

Code 4002 is `ZoomVideoSDKErrors_Session_Audio_No_Microphone`. It belongs to the audio and video group of the `ZoomVideoSDKErrors` enum, which has four entries in the Linux API reference of the Zoom plugin for Claude (`anthropics/knowledge-work-plugins`). The two audio codes are 4001, `Session_Audio_Error`, and 4002. Video has its own pair of numbers: 5001 is `Session_Video_Error`, and 5002 is `Session_Video_Device_Error`. Written out in full, with the enum's prefix, the entries are:

```cpp
// Audio/Video errors
ZoomVideoSDKErrors_Session_Audio_Error = 4001,
ZoomVideoSDKErrors_Session_Audio_No_Microphone = 4002,
ZoomVideoSDKErrors_Session_Video_Error = 5001,
ZoomVideoSDKErrors_Session_Video_Device_Error = 5002,
```